A proxy that asks for a username and password through basic authentication works with Claude Code once the credentials are part of the proxy address. Keep the password itself in secure credential storage or an environment variable, since hardcoding it in scripts is something to avoid. The URL takes the form `http://username:password@proxy.example.com:8080`, and it is supplied to Claude Code before launch with `export HTTPS_PROXY=http://username:password@proxy.example.com:8080`.